**Why a bare `y` can accept an unrelated Claude Code dialog**

A Claude Code dialog that lists `y` and `n` as its keys handles those letters on its own, without any entry in `~/.claude/keybindings.json`. Adding a bare-letter binding has a wider effect: the letter then also works on dialogs that never showed it as a key. The reason is that dialogs route accepting and cancelling through the same pair of `Confirmation` context actions even when the question isn't yes or no. That pair is `confirm:yes` and `confirm:no`.